# Worked example: requesting Access Transparency events on Claude Platform on AWS

A developer on Claude Platform on AWS wants to list `anthropic_access` events, which Access Transparency writes to the Compliance API Activity Feed when someone at Anthropic views the organization's data. On this platform, no Compliance API key is involved. Each request is signed with AWS credentials, and the IAM principal doing the signing needs the `aws-external-anthropic:ListComplianceActivities` action.

Before signing, the HTTPS request looks like this:

```http
GET /v1/compliance/activities?activity_types%5B%5D=anthropic_access
Host: aws-external-anthropic.{region}.api.aws
anthropic-version: 2023-06-01
```

She replaces `{region}` with the region of one of her organization's workspaces. The query string is optional and narrows the result to Access Transparency events. She leaves the brackets in their encoded form, `%5B%5D`, because the signature won't match otherwise.

Her first attempt returns a 400 error with the message `Compliance API is not enabled for this organization`. That response means the Compliance API is off, so she turns on the **Compliance API** toggle on the Compliance page of the Claude Console (platform.claude.com/data-controls/compliance). Using the toggle requires a separate permission, `aws-external-anthropic:UpdateComplianceSettings` on `Resource: "*"`, which her principal has through the `AnthropicFullAccess` policy.

After waiting about 1 minute, she resends the request and receives an empty list. Any list, empty or not, confirms that the Compliance API is on. She plans another read later, because an event can take up to 2 business days to appear.